Before writing the test script for a Claude-powered morning news briefing agent, a developer wants speed, search counts and token use to appear in the report with no extra setup. What should the fields be called?

The full viewer for the `/claude-api build-eval` layout reads performance data from `results.jsonl` rows by exact key name. Its default perf columns use `latency_s`, `tool_calls`, `web_searches` and a `usage` object with four token counts:

```json
{
  "latency_s": 8.4,
  "tool_calls": 3,
  "web_searches": 2,
  "usage": {
    "input_tokens": 1200,
    "output_tokens": 450,
    "cache_read_input_tokens": 0,
    "cache_creation_input_tokens": 900
  }
}
```

A near match such as `latency` won't fill the default column. If the runner skips some of these fields or measures others, a `perf_fields` list in `.claude/hillclimb/<flow>/_state.json` declares what was measured so the table doesn't show zeros.